# Choosing a mechanism when one MCP request and response is not enough

A server author working with Model Context Protocol (MCP) specification revision 2026-07-28 has four mechanisms for work that goes beyond a single exchange.

**A later tool call depends on an earlier one: use a handle.** The revision removed protocol-level sessions (SEP-2567). A server that needs state across calls mints an explicit handle, which is passed as an ordinary tool argument.

**The server needs more information to process the current request: use Multi Round-Trip Requests (MRTR).** This pattern replaced server-initiated requests such as `roots/list`, `sampling/createMessage` and `elicitation/create` (SEP-2322). The server answers with an `InputRequiredResult`, marked `resultType: "input_required"`, and puts its requests in `inputRequests`. The client retries the original request and supplies `inputResponses`.

**The client should poll for the outcome: use the tasks extension.** Experimental tasks left the core protocol for the official extension `io.modelcontextprotocol/tasks` (SEP-2663). The condition is that the client declares the extension in the request's capabilities, and the server then decides when to return a task handle. The client polls with `tasks/get` in place of the old blocking `tasks/result`, and it sends input to the server with the new `tasks/update`. The `tasks/list` method was removed.

**The client should hear about changes: use `subscriptions/listen`.** It is one long-lived POST-response stream that delivers server-to-client change notifications the client has opted in to (SEP-2575). It took the place of the HTTP GET endpoint and of `resources/subscribe` and `resources/unsubscribe`.